Amateur cooks using a recipe-scaling app stare at a spinner for a long stretch whenever they ask Claude to rework a wedding menu. The developer has been rotating canned messages like "Almost there" to fill the silence, and none of them reflect what is really happening.

Thinking titles replace those canned lines. A thinking title is a short status line, streamed while Claude reasons, that says what Claude is working on. The feature is in beta on select models, so every request has to carry the beta header `thinking-display-titles-2026-12-01`. A request that asks for `"titles"` without that header gets a 400 error. In the Python SDK, the header goes in the `betas` list of a streaming call:

```python
client = anthropic.Anthropic()

with client.beta.messages.stream(
    model="claude-opus-5-6",
    max_tokens=16000,
    betas=["thinking-display-titles-2026-12-01"],
    thinking={"type": "adaptive", "display": "titles"},
    messages=[{"role": "user", "content": "Scale this menu to 140 guests."}],
) as stream:
    for event in stream:
        if event.type == "thinking":
            print(event.thinking, end="", flush=True)
```